**SEP-2243: comparing integer parameter values**

SEP-2243, the Model Context Protocol (MCP) proposal created on 2026-02-04 that mirrors request body values into HTTP headers on the Streamable HTTP transport, includes an implementation note about integers. When a server validates an integer parameter value, it SHOULD compare the header value with the body value numerically rather than as strings. Under that comparison `42.0` and `42` are considered equal, even though their text differs.